Trail reports for a hiking club grow all season, and the club's assistant rejects two of Claude's requests as "invalid line number": one containing -1, the other 0. The developer had allowed only positive values.

Both numbers are legitimate in Claude's text editor tool (`str_replace_based_edit_tool` on the Messages API). In the `view` command, `view_range` holds a start line and an end line counted from 1, and an end line of -1 means "continue to the end of the file". It applies to files only, not directories.

```json
{"command": "view", "path": "ridge_trail.txt", "view_range": [40, -1]}
```

In the `insert` command, `insert_line` is the line after which the text goes, so 0 means the beginning of the file.

```json
{"command": "insert", "path": "ridge_trail.txt", "insert_line": 0, "insert_text": "CLOSED until May\n"}
```

The validator needs to accept both values.